**Q: I'm drafting an authorization proposal for MCP but haven't submitted it. Do I have to wait until it's formally in the process to get feedback?**

You don't. The Authorization Interest Group of the Model Context Protocol (MCP) gives feedback both before and during the SEP process, the route MCP proposals (SEPs) follow. Authorization-related SEPs, ext-auth extension drafts, reference implementations, and demos are presented on the group's call and in `#auth-ig` Discord threads. The group's rough consensus is recorded in meeting notes, which sponsors and Core Maintainers can draw on. As an author you can also use the group's problem statements, use-case catalogues, and recommendations, which are shared in `#auth-ig` threads and on SEP pull requests.